Sofia is writing validation code for a review tool at an education nonprofit. Reviewers mark individual flagged messages as fine or not fine, and she needs to know what to collect for each message before the tool submits the result.

For Respond to Review Case, the beta Claude API endpoint that closes a compliance review case, each entry in the `verdicts` array has three fields. The `determination` is the conclusion on that message, `"violation"` or `"no_violation"`. The `item_id` comes from one of the case's `transcripts`, the list of its messages. The `policy_category` names the category that the message violated, using the values that the request's `policy_categories` accepts. With placeholder IDs, the array looks like this:

```json
[
  {"item_id": "ITEM_A", "determination": "violation", "policy_category": "surveillance"},
  {"item_id": "ITEM_B", "determination": "no_violation"}
]
```

Sofia's rule is that `policy_category` is optional with `violation` and is left out with `no_violation`.